**Worked example: a morning code review in Claude Code Desktop**

Priya wants Claude to review her project each morning. Scheduled tasks fit this need, because they start a new session automatically at a chosen time and frequency, and daily code reviews are a typical use alongside dependency checks and morning briefings.

She skips the creation dialog and types a request into a local Desktop session:

```
set up a daily code review that runs every morning at 9am
```

This creates a recurring task. A request for a single moment behaves differently:

```
remind me at 3pm tomorrow to check the deploy
```

That one creates a one-time task, which disables itself after it fires.

Priya often leaves edits uncommitted overnight. By default a local scheduled task runs against the working directory as it stands, uncommitted changes included. She prefers each run to have its own isolated Git worktree, so she opens the task's detail page, clicks the pencil icon and selects **Worktree** in the **Edit** form. The checkbox is available because the task's folder is a Git repository. The same form lets her change the **Description** or switch the schedule to **Manual** or **Custom**.

Later she wants a test run every 30 minutes. The forms stop at a 1-hour minimum, but the minimum for a Desktop task is 1 minute when Claude sets the schedule, so she asks for it in a session. Her Desktop tasks get MCP servers from config files and connectors, and she can configure permission prompts separately for each task.